The last open ticket from a warehouse-robotics vendor's rollback reads "remove the old copy of the data". The vendor's troubleshooting agents run on self-hosted Claude Managed Agents on Kubernetes, and the assignee asks who can do this and from where.

A restore leaves the replaced data in a database named `<database>_upgraded`. Removing it is a job for a database administrator, who connects to the `postgres` database and runs:

```sql
DROP DATABASE <database>_upgraded;
```

Before the ticket is worked, one question needs an answer. The `_upgraded` database still holds everything that clients wrote between the backup and the restore, which the restore itself discarded from the live deployment. Deleting it can't be undone, so the statement should wait until the team is sure that none of those records are needed.